**Q: Short version, please: how do I move memory from another AI into Claude? Team plan, legacy memory.**

It takes three steps in Claude's legacy memory experience, the one that shows **Memory** in **Settings > Capabilities** or a **Generate memory from chat history** setting:

1. Export your memory from your current AI service by sending it a prompt. Anthropic recommends one written for this purpose.
2. Open the import flow in Claude, on the web or in Claude Desktop.
3. Paste the exported text into the flow's text box and click "Add to memory" to import it.

Your updated memory appears within 24 hours once the import is complete. The feature is experimental, so some imported memories may not be incorporated.